**Verifying setup by what the Console displays**

To confirm that nothing was skipped while configuring Linked billing, a Claude Platform beta, start with what should be absent from the app's page in the Claude Console: any warning about being unable to authenticate. Next, look for four items (identity provider, **Expected audience**, operator service account, default workspace), all on the **Client authentication** tab. Finally, `billing:attribution` should be on under **Billing**, joined by **Offline access** for apps that want refresh tokens; both are on the **Permissions** tab.